**My validator rejects a repeated `tool_use_id`. Is the repeat a bug?**

*We have a check that each tool call gets exactly one result, and it fires on our async conversations.*

Relax the check for async calls. With async tools on the Claude Messages API, the outcome of a slow call arrives as a further `tool_result` block that reuses the original call's `tool_use_id`. The ID shows up first in the running result, which keeps the call open:

```json
{ "type": "tool_result", "tool_use_id": "toolu_01", "content": "Started job 12. The tests are still running.", "status": "running" }
```

It shows up again in the final result, which ends the call:

```json
{ "type": "tool_result", "tool_use_id": "toolu_01", "content": "227 passed, 1 failed: test_login" }
```

This works on Claude Opus 4.8 and newer models. An older model returns a 400 error for running or late results.